An owner wants to know two things about a Claude-powered app: whether its JSON validates against a schema and whether its prose is readable. Code can settle the first for free, so paying for a judge there buys nothing. The second takes judgment, and handing it to a programmatic check to save cost would measure the wrong thing. Both choices follow one rule for eval graders: pick the cheapest method that genuinely measures what the owner cares about.